# Which limit stopped my thread? A decision guide for Claude Code projects

A thread is a session that Claude starts for one task inside a Claude Code project, a feature in public beta on Pro, Max, Ultra, Team, and Enterprise plans. Four different limits can stop one, and each calls for a different response.

**Did it reach your plan's five-hour or weekly usage limit?**
No action is needed if you want the work to go on. A thread or the project conversation waits, and by default it continues on its own at the reset. If you don't want that, turn off **Continue threads automatically when usage limits reset** in **Project settings > General** before the reset arrives. The switch covers the whole project. While it is off, you resume a thread or the conversation by messaging it after the reset.

**Does it say "Additional usage credits are required"?**
The request is one your plan covers only with usage credits, such as a model or context size the plan doesn't include, and credits aren't turned on. The project conversation can hit this too. Send another message to retry once credits are available.

**Does it say "Claude ran out of context on this turn"?**
The thread's context window is full. Read the rest of the message. If it says the thread continues in a fresh session, the thread carries on by itself. If it doesn't, ask Claude in the project conversation to start a new thread for the remaining work.

**Does it say "Reached the turn limit"?**
The `CLAUDE_CODE_MAX_TURNS` variable caps agentic turns, and the thread has reached that cap. Another message lets it continue. You can also raise the variable or remove it where it's set.